The Files API, which stores an uploaded file once and returns a `file_id` for reuse, is available on the Claude API through two other APIs. The Messages API accepts the `file_id` in a `document`, `image` or `container_upload` block. Managed Agents can mount uploaded files in a session's sandbox or take a `file_id` in a `user.message` event. Both routes have the status Available on the Claude API, and both cover all models.